Temperature is a parameter that controls how random a language model's predictions are while it generates text. The concept is general and is not unique to Claude. By adjusting temperature, a user can encourage a model to explore rare, uncommon, or surprising word choices and sequences instead of selecting only the predictions it considers most likely.